Text streams onto the screen in a screenwriting partner app built on `claude-opus-5-5`, and its logging code searches the text events for signs of discarded reasoning without finding any.

The record it needs is `input_transformations`, the array in which the Claude API lists thinking blocks that were dropped or let through while invalid under preserved thinking. It appears when the request carries the beta header `thinking-binding-controls-2026-08-01` and the model supports thinking. In a streamed response, the array arrives at the very beginning, inside the `message` object of the `message_start` event.

One case changes where to read it. After a mid-stream fallback, the final `message_delta` event carries the `input_transformations` that counts. The logger therefore stores the array from `message_start` and, when a fallback has happened during the stream, replaces it with the array from that last `message_delta` event.